Listing a bot in `.claude/skills/steward/SKILL.md` isn't enough for Claude's PR Steward to start on that bot's pull requests, either automatically or on request. The repository also has to use **On** or **On (including drafts)**. Expect a side effect for human authors, because both values make PR Steward begin unprompted on their eligible pull requests too. An Owner, or a person with the Claude Ship Admin permission, picks the value under **Organization settings > Claude Ship**, in the repository's **Edit** dialog, from the **Steward** menu.